For MCP tunnels in Claude Enterprise, an added host takes its certificate authority (CA) from its first host: both use the same CA. Keep this in mind when you list the CAs in use during a tunnel check. The fingerprint to expect for the added host is that of the first host's CA, although its proxy might still serve a certificate from an old CA after a failed or unfinished replacement.